**Q: I've barely used AI tools, and my sister uses them daily. I assume "AI Fluency: Framework and foundations" is either too advanced for me or just prompt tricks she already knows. Which is it?**

Neither assumption matches the course's goal. "AI Fluency: Framework and foundations" on Claude Academy aims to make AI Fluency accessible and useful to everyone, no matter what stage of AI expertise they are at, so it is meant for both you and your sister. It also isn't a collection of tricks. Anthropic and the framework's authors, Rick Dakan and Joseph Feller, share the vision of helping people interact with AI effectively and responsibly, beyond just "cool prompts." Foundational prompting techniques are covered, alongside Delegation, Discernment, and Diligence.